**`oauth.scopes` and `authServerMetadataUrl` during MCP re-authentication**

`oauth.scopes` and `authServerMetadataUrl` are settings on an MCP server in Claude Code, and they determine which scopes are requested when you authenticate again after the server refuses a tool call with HTTP 403 `insufficient_scope`. When either is set for the server, Claude Code requests that setting's scopes. With neither set, it requests the scope the server named in its refusal. A scope that is missing can be added to `oauth.scopes`.